**Our migrated spend report for one model came back empty with no error at all. On the old Claude Enterprise reports, a bad filter failed loudly. What's going on?**

Check the spelling of the name in `models[]`. The legacy Claude Enterprise usage and cost reports answer an unrecognized `models[]` name with a 400 error. The Usage and Cost Analytics API (beta) doesn't reject it: the name matches nothing, so a typo looks the same as a model that had no usage. Any error handling that relied on the 400 to catch bad names won't fire on `/analytics/usage` or `/analytics/cost`. To see the model names that have data in your range, run the request with `group_by[]=model` and no `models[]` filter.